# Planning Resources for an Organization-Wide Claude Code Rollout

Claude Academy has a page titled "Set up and govern Claude Code." It is meant for people who deploy Claude Code across an organization, and it treats the job end to end: setup, governance, and rollout. Four planning resources lead the page, and each answers a different question.

The first is the deployment wizard. An administrator answers a few questions about the organization's environment, and the wizard returns a Claude Code deployment guide tailored to those answers. Its link is labeled "Start here."

The second is the enterprise admin guide, which lays out a Claude Enterprise rollout as four phases:

1. Technical setup
2. Launch
3. Enablement
4. Scaling adoption

The third is the Enterprise billing overview. It explains two things about a Claude Enterprise plan: how usage is metered and how it is invoiced.

The fourth is the communications toolkit, a collection of ready-to-send templates for Slack, Teams, and email. Templates are provided for every stage of the rollout.

Between them, the resources cover four questions. The wizard addresses how to deploy Claude Code in a particular environment, the admin guide addresses which phases a Claude Enterprise rollout passes through, the billing overview addresses metering and invoicing on the Enterprise plan, and the toolkit supplies the messages to send along the way.